Under zero data retention on Claude Platform, receiving a tool's input unbuffered as Claude generates it is an eligible use, though Covered Models are subject to restrictions. A developer checking eligibility therefore needs to consider the model as well as the feature. The capability with this qualified status, turned on by setting `eager_input_streaming` to `true` on a user-defined tool, is fine-grained tool streaming.